Drawing a tree of AI workers for a construction-bid estimator, a developer hard-coded the coordinator's name to find the root. Renaming that agent broke the diagram.

The thread list in Claude Managed Agents (beta, header `managed-agents-2026-04-01`) carries fields for this. The full list includes the primary thread, whose `parent_thread_id` is `null` (`None` in Python). Every other thread is a child thread. A second field, `workflow_run_id`, is `null` except on the threads of a workflow run. This Python loop sorts the threads without relying on names:

```python
for thread in client.beta.sessions.threads.list(session.id):
    if thread.parent_thread_id is None:
        kind = "primary"
    elif thread.workflow_run_id is not None:
        kind = "workflow run"
    else:
        kind = "child"
    print(kind, thread.status)
```

In the Go SDK, the fields are `ParentThreadID` and `WorkflowRunID`, and the empty value is `""`.